A consultancy ships the same helpdesk ticket tagger to several clients. One hosts on Microsoft's cloud, two host on Google's, and the developer keeps a note that says only "Haiku 4.5" beside each deployment. He needs the literal strings for the config files.

On Microsoft Foundry, Claude Haiku 4.5 is addressed as `claude-haiku-4-5`. Google Cloud has two offerings with two spellings, so he must first ask each client which one they use. Claude Models on Google Cloud (Google managed) separates the date with an at sign: `claude-haiku-4-5@20251001`. Claude Models on Google Cloud (Anthropic managed) separates it with a hyphen: `claude-haiku-4-5-20251001`, the same string as the Claude API model ID. The two Google IDs differ by that single character, which makes it the detail to check when he fills in each client's file.